`display_name`, `current_value` and `desired_state` hold English display text in Security posture results from Claude Platform's Compliance API, and their wording can change. Strings like "Single sign-on (SSO)" or "On" are therefore suited to showing on screen and poorly suited to program logic. The control's `id` has a different guarantee. Values such as `sso_enabled` and `directory_sync_enabled` are identical across all organizations and never change.